Keeping track of the AI video tools being piloted by a HubSpot team meant keeping a JSON file of tool entries and metadata current. That file feeds a dashboard built as a Claude artifact, and a Claude skill refreshes the dashboard periodically from notes, meetings and web sources. Two Claude Cowork capabilities were credited as key to maintaining the file: file system access and sub-agents. The dashboard's builder, who gave that assessment, is Oscar Estrada, HubSpot's Senior AI Creative Technologist.